**The Auto mode server row as a gateway test**

The **Auto mode server** row in Claude Code's `/status` output reports on auto mode's server-side checks, and two readings of it test whether those checks work through an LLM gateway. In an affected developer's usual shell, start a session through the gateway:

```bash
claude --permission-mode auto
```

Read the row before the first prompt. Ask Claude to run a shell command, wait for the reply, and read the row a second time. The test needs Claude Code v2.1.345 or later, since earlier versions can miss a gateway that changes tool-use IDs.